**Q: I want the dream to rewrite my existing store in place, but I'm seeing 403 and 409 errors. What are the rules?**

In-place writing is the `update_existing` output behavior of `POST /v1/dreams`, the Claude API's beta endpoint (header `anthropic-beta: dreaming-2026-04-21`) for jobs that reorganize a memory store from past sessions. The result goes into the input memory store and no new one is made.

```json
"output_behavior": {"type": "update_existing", "memory_store_id": "memstore_..."}
```

That `memory_store_id` must match the store in the `memory_store` entry of `inputs`. A 403 error comes back when your credential isn't allowed to write memory stores. A 409 error comes back while another `update_existing` dream on the same memory store hasn't fully stopped, so wait for that dream to stop before trying again.